**`InvokeModel` on Amazon Bedrock: the user profile ID's position**

`InvokeModel` follows Amazon Bedrock's general rule for the user profile ID, which attributes a Claude request to an end customer: `user_profile_id` sits at the top level of the body. This fragment omits the other fields:

```json
{
  "user_profile_id": "uprof_011CZkZCu8hGbp5mYRQgUmz9"
}
```

`Converse` is the call that departs from this layout. There the field belongs inside the body's `additionalModelRequestFields` object.